A game studio's technical lead, Tomasz, suspects that his team's instructions for coding agents hold material that doesn't belong there, but he isn't sure what to look for. The AGENTS.md file has pasted endpoint references, a long "never do this" list, a walkthrough for new hires, and a line telling the agent to read several files before starting anything.

The marketplace listing for MSApps Agents MD Optimizer, a Claude plugin that audits agent-instruction files like CLAUDE.md and AGENTS.md, says it detects anti-patterns of this kind. The listing names four as examples: embedded API docs, negative rules, tutorials, and preemptive file preloads. Each of Tomasz's four items matches one of them. He can add the plugin to Claude from its marketplace page and have it audit the file and rewrite it lean.